Claude Haiku 5.5's token prices are up to 90% lower than Claude Haiku 4.5's, but a workload's bill can fall by less. On Anthropic's 79 Claude Managed Agents test tasks, run October 7, 2026, token cost dropped about 75%. The gap came from large prompts: about 5% of Claude Haiku 5.5's requests exceeded 100,000 tokens, and such requests pay the higher prices set by long context pricing. That small group accounted for 73% of the model's cost. The figures use list prices with 5-minute prompt caching and exclude session runtime.